Accepting Anthropic's zero data retention (ZDR) terms can have a project-wide reach for a company that serves end customers through Claude Models on Google Cloud (Google managed). All end customers in one Google Cloud project can receive ZDR after the acceptance. The condition that makes this possible is the project's link in the Verification Portal, which platforms set up so user profile IDs are recognized and which they cannot remove themselves afterward.